A front-end engineer, Noor, is new to MCP. She is writing the markup for a panel that will appear in a Claude conversation, and she can't see how her script learns what the tool was asked or what it answered.

In an MCP App (UI that an MCP server supplies and the host renders), the MCP Apps SDK's JavaScript browser client, `App`, provides two handlers. `app.ontoolinput` receives the tool call's `arguments`. `app.ontoolresult` receives the result that the host pushes, including `structuredContent` (the data object) and `content` (the text). The quickstart's dice view draws from `structuredContent` and falls back to `content?.[0]?.text` when it is absent:

```js
let lastArgs = { sides: 6, count: 1 };
app.ontoolinput = ({ arguments: args }) => { if (args) lastArgs = { ...lastArgs, ...args }; };
app.ontoolresult = ({ structuredContent: sc, content }) => {
  document.getElementById("summary").textContent =
    sc ? sc.count + "d" + sc.sides + " → total " + sc.total : (content?.[0]?.text ?? "?");
};
await app.connect();
```

Both handlers are assigned before `connect()`.